An edit to `.gitignore`, or to another file that configures git, CI, or a coding agent, is a change that Claude Code leaves for you to commit when you run `/ship` to open a pull request. Do the commit by hand and keep it off the default branch, then repeat `/ship` with its arguments unchanged. You can recognize this case by the message `Your work changes files that can run code or set rules elsewhere`.